Closing the month can be held up by uncoded or unexported items, failed exports and missing documents. A finance team can locate these, along with other close blockers, from within Claude, and can then review and recode expenses in the same place. The marketplace plugin that provides this is Payhawk, which brings the Payhawk spend management platform into Claude.